A student newspaper plans to summarize its decades-old archive in one afternoon with Claude Platform on AWS. The editor sets a monthly spend limit equal to the exact amount left in the budget, expecting requests to halt at that dollar.

The stop is not that precise. Spend on Claude Platform on AWS is computed at list prices, and recent usage can take about 2 hours to show up in it. During that lag, requests keep succeeding, so usage can go past the limit before failures begin. Whatever exceeds the limit is billed.

This delay affects both kinds of ceiling: limits that an Admin sets for the organization or a workspace, and the monthly spend cap that belongs to the usage tier. Because her job spends quickly, the editor sets the limit some distance under the real budget, leaving room for what roughly 2 hours of the job could cost.